"Publish to org" puts a Claude plugin into the organization's library without a reviewer when the Team or Enterprise organization doesn't require review. The plugin is then available for everyone in the organization to install. One exception affects timing: if the organization has security scanning turned on, the plugin isn't listed for other members until it passes the scan. The scan usually takes a few minutes.